"It just says no," reports a technician at a greenhouse-automation company whose script can't reach the irrigation-planning agents with his work login. The on-call engineer asks for the status code, because it separates two different problems.

On a self-hosted Claude Managed Agents server with single sign-on, where callers send tokens from an OpenID Connect (OIDC) identity provider, a failed sign-in gives one of these responses:

| Response | Meaning | Text in the server's log line |
| --- | --- | --- |
| `401` | The token failed a check | `oidc token` |
| `403` | No `roles` entry matches the token's groups | `token holds no role` |

If the technician saw `401`, the engineer searches the log for `oidc token` and reads the reason given on that line. If he saw `403` and the log shows `token holds no role`, the place to look is the `roles` list in the `auth.issuers` entry, compared with the groups his token carries.